**Q: PHP and C# shop here, plus some shell. What's the entry point for the Claude Enterprise Plugins API in each, and does `limit` cap my results?**

PHP uses `$client->organization`, C# uses `client.Organization`, and the `ant` CLI groups the commands under `ant organization`. For the rest of the SDK family, the base spelling is `client.organization` (as in Python), Go matches C# with `client.Organization`, and Java and Rust call `client.organization()`.

As for the cap: no. Wherever the SDK or the CLI fetches further pages on its own, `limit` only decides how many items come in each page, and iteration continues past that number. The option is spelled `Limit` in C# and Go and `.limit()` in Java and Rust.